**How to run a first data room review in Claude Cowork**

1. **Add the Corporate Legal plugin if you can.** Its M&A skills are built to go through a data room, extract change-of-control provisions and cite each finding to its document. Where an admin manages plugins and this one isn't available yet, move on, because the prompt in step 4 does not depend on it.

2. **Connect the data room.** Add the Box or Datasite connector, depending on where the room lives. Any other tool you want Claude to use needs its own connector, and you decide the permissions and access. Reading the room directly means Claude works from the current index, so a late upload is not left out the way it would be from a downloaded zip.

3. **Set the working folder.** Place the diligence request list and your summary template together in one folder on your machine, for example `Deals / Project-Silvern` holding `diligence-request-list.docx` and `diligence-summary-template.docx`. In the Claude desktop app, choose Add folder and select it. Then save it as a project, which keeps the request list, instructions and memory attached while new documents arrive. Claude reads from the connected room and saves the index and summary into this folder.

4. **Send the prompt.**

```
Read every document in the connected data room. Categorize each by type, then for the material contracts extract counterparty, term, change-of-control, assignment, and consent provisions. Flag the material issues and draft the diligence summary with a citation back to the source document and section for every entry.
```